Spotify employees can describe an idea and have Claude build a working prototype in an hour or two, according to the Spotify episode of Office Hours with Boris Cherny on claude.com. The guest, Chief Architect and VP of Engineering Niklas Gustavsson, said: “I found myself not using an IDE anymore. The way that I was working had completely changed. A change that I had not seen in the 30 years that I’ve been doing this type of work.” An IDE is an integrated development environment for writing code.